Approval requests are flooding the inbox of a coffee roaster's operations lead. Four agents on Claude Fable 5.2 share notes while handling orders, stock and shipping labels, and lately they ask permission for chores they once completed alone.

The likely place to look is what the agents carry between sessions. Cautious instructions can accumulate in memory, notes and instruction files, and when Claude Fable 5.2 follows them closely it can ask for approvals that aren't necessary. In early testing Anthropic saw this mostly when several agents worked together, as they do here.

The remedy is to remove outdated instructions from the agents' context, for example an old "never retry" note that no longer applies. Those edits should take effect in new conversations only. The developer's own confirmation step stays in place for risky or irreversible actions.